**The 1-10 grader scale**

The grader scale in a prompt evaluation (eval) workflow typically runs from 1 to 10. A grader is the component that scores Claude's responses by answer quality, and points on its scale read as follows:

- **10**: a perfect answer with no room for improvement.
- **4**: an adequate answer that definitely has room for improvement.
- **Lower scores**: poor responses.

These meanings come from Claude Academy's course "Claude with Google Cloud's Vertex AI".